`/v1/organizations/usage_report/messages` is the usage endpoint of the Usage and Cost API on Claude Platform. It tracks token consumption across a whole organization and provides detailed breakdowns by model, workspace and service tier. The endpoint belongs to the Admin API and requires Admin API credentials. The Usage and Cost API is a legacy API, supported for Claude Console organizations. New integrations should use the Usage and Cost Analytics API, which is in beta.